**Four things to get right before a new signer reaches the tunnel**

For a Claude Enterprise MCP tunnel deployed with your own server certificate, check the new certificate authority (CA) against four points. Is it a self-signed root? Does it satisfy every one of the tunnel's CA certificate requirements? Is the tunnel its only use? Is its certificate stored as `ca.crt` in a directory that is new? The work happens in your own certificate system, after you record the old CA's fingerprint, in the step "Create the new CA".